Devika, a solo developer, wants an agent that drafts a reply whenever a customer emails her small bookshop, even while she is asleep. She has stalled for a week designing strict ordering and once-only processing before writing any of the agent.

The MCP Events extension, which lets an MCP client subscribe to upstream happenings and react without the user present, fits the job, and its design suggests she can aim lower. According to SEP-3415 (created 2026-10-05), eventual consistency with deduplication is sufficient for most agent use cases, such as reacting to new emails, triaging alerts and responding to messages. In practice, her client deduplicates on `eventId`, the server-assigned identifier of the upstream event, so that one email delivered twice counts once. This holds for most cases and not all: a server that needs stronger guarantees can implement them itself.